A researcher studying group discussions wants her Linux program to receive each participant's picture frame by frame. She goes looking for a ready-made drawing surface, finds none, and her frame handler stays silent.

The Zoom Video SDK on Linux has no Canvas API, according to the Zoom plugin's troubleshooting guide, so video goes through the Raw Data Pipe. Frames are not received unless the app subscribes to each user's video pipe. The guide does this in the `onUserVideoStatusChanged` callback, looping over the user list:

```cpp
void onUserVideoStatusChanged(..., IVideoSDKVector<IZoomVideoSDKUser*>* userList) override {
    for (int i = 0; i < userList->GetCount(); i++) {
        IZoomVideoSDKUser* user = userList->GetItem(i);
        IZoomVideoSDKRawDataPipe* pipe = user->GetVideoPipe();
        pipe->subscribe(ZoomVideoSDKResolution_720P, videoDelegate);
    }
}
```

For every user, `GetVideoPipe()` returns the pipe, and `subscribe` attaches her `videoDelegate` to it at 720P resolution.